An engineer who points Claude Code at an LLM gateway or proxy does so with a custom `ANTHROPIC_BASE_URL`. If the organization runs Claude Enterprise with its own encryption key (customer-managed encryption keys, or CMEK), that routing has a side effect: Claude Code's operational telemetry isn't covered by the key. The engineer can switch the telemetry off with an environment variable whose value is `1`:

```bash
DISABLE_TELEMETRY=1
```